**Q: Full list of changed-field values for OAuth app updates in the Claude Compliance API, please. I'm building a lookup table.**

On the `platform_oauth_app_updated` activity from `GET /v1/compliance/activities`, each entry in the optional `updates` array has a `type` that names the OAuth app field that changed. There are 14 possible values:

- `apple_ios_attestation_environment`
- `apple_ios_bundles`
- `client_federation_rule_id`
- `display_name`
- `homepage_uri`
- `logo_image_sha256`
- `logo_uri`
- `name`
- `redirect_uris`
- `scopes`
- `status`
- `unspecified`
- `user_restrictions`
- `verification_status`

Keep `name` and `display_name` as separate rows in your table, and likewise `logo_uri` and `logo_image_sha256`. Each entry also has `previous_value` and `current_value` strings.